Results season is approaching for an analyst who follows retail stocks. He wants scenarios ready before each company reports, a write-up afterwards, refreshed forecasts, and a full first report on a company that he is adding to his list.

The equity-research plugin in Anthropic's Claude for Financial Services has a skill and slash command for each step:

- Before the report, earnings-preview (`/earnings-preview`) gives pre-earnings scenario analysis and key metrics.
- After it, earnings-analysis (`/earnings`) produces post-earnings quarterly update reports.
- With the new numbers, model-update (`/model-update`) updates financial models with new data.
- For the new company, initiating-coverage (`/initiate`) produces what the repository calls institutional-quality initiation reports.

He should note that `/earnings` and `/initiate` are shorter than their skill names. The repository holds the user responsible for verifying outputs.